Whether an application reaches Claude through Microsoft Foundry, Claude Models on Google Cloud (Google managed), Claude Platform on AWS, Amazon Bedrock or the Claude API itself, it can summarize early turns and pass the latest ones along verbatim, with beta status in each case. Amazon Bedrock (bedrock-runtime) offers the same beta, provided the call uses the InvokeModel API and places the beta value `compact-2026-09-04` in the body of the request. The capability is called keep-tail compaction.